**A browser action reviewed outside auto mode**

Lena tests a web shop's checkout page by letting Claude Code act in her browser through Claude in Chrome. She has an allow rule matching the browser action and runs in `acceptEdits` mode. She assumed the classifier, the model that reviews actions in place of the user in auto mode, had no part in her session because she never switched to auto mode.

Claude in Chrome actions are an exception. The classifier can review a Claude in Chrome action that an allow rule matches, even in Manual mode (config value `default`), `acceptEdits` mode, and `dontAsk` mode.

Switching among those three permission modes with Shift+Tab in the CLI, or otherwise, doesn't guarantee that an allowed browser action skips review, and Lena shouldn't treat her allow rule as the last check.